**Complex changes, code reviews and multi-step features in Claude Code**

A feature that takes many steps to implement benefits from having Claude explore the goal in detail before it executes on any code. So does a complex change that needs planning, or a code review that should be done safely. For all three, the Claude Code feature to choose is Plan Mode, which you enable by pressing Shift + Tab until "plan mode on" appears in the status bar.